`content_block_stop` and `message_stop` are the two closing markers in the Claude API's raw Server-Sent Events (SSE) stream, and both have minimal payloads. `content_block_stop` ends a content block and says which one through its `index`. `message_stop` ends the whole message and contains nothing except its `type`.

```
event: content_block_stop
data: {"type":"content_block_stop","index":0}

event: message_stop
data: {"type":"message_stop"}
```

In a real stream, a `message_delta` event with `stop_reason` and usage arrives between these two.